A travel-itinerary planner renews its users' Claude identity tokens in the background, with no visit to the login page. The product manager asks whether this ongoing access lasts forever once approved, and who is able to stop it.

In Sign in with Claude (beta), that renewal uses a refresh token, obtained by turning on **Offline access** on the app's **Permissions** tab and adding `offline_access` to `scope`. The refresh token belongs to a sign-in connection, and either side can end that connection: the app can, and so can the user. The planner should therefore expect that a traveler may end the connection behind a stored `refresh_token`, and its developers have the same option for their app.